**Worked example: connecting a self-managed GitLab to Claude Tag**

Priya administers Claude Tag for a company whose GitLab runs at `gitlab.example.com`. Three GitLab groups want Claude's help with issues and merge requests.

She starts with identity. A group access token suits a single group, and a project access token suits a single project. With three groups to cover, she takes the recommended route: a dedicated service account in GitLab, added to all three groups, with a personal access token of its own. That one identity covers each group the account belongs to.

Next she opens **Organization settings > Claude Tag > Claude's connectors**, clicks **Add**, selects **GitLab**, and pastes the token. The **Allowed websites** field is preset to `gitlab.com`, which is not her server, so she switches to the **Advanced** tab and adds `gitlab.example.com` under **Allowed websites**. It is the first GitLab credential added from that tab, so it will be on in every workspace and channel once saved. That reach is what she wants, and she clicks **Connect**.

Afterward, a developer starts a new thread and asks about a pipeline, and that thread has the connector without any extra step. A colleague is still working in a thread begun the day before. Existing threads do not pick up the connector on their own, so he asks Claude to use GitLab by name.